The `packages` field of a Claude Managed Agents (beta) cloud environment installs packages into the sandbox before the agent uses it. Under `limited` networking, specifying `packages` requires `allow_package_managers` to be `true`. Without it, the API rejects the request with a 400 error, and listing the registry hosts in `allowed_hosts` does not avoid the rejection. A valid Python SDK request:

```python
environment = client.beta.environments.create(
    name="data-analysis",
    config={
        "type": "cloud",
        "packages": {"pip": ["pandas", "numpy"]},
        "networking": {"type": "limited", "allow_package_managers": True},
    },
)
```